When a Claude request misses the prompt cache unexpectedly, the useful thing to know is where its prompt prefix differs from that of the request sent before it. Claude Platform can make this comparison between the current and previous requests and report the location of the change. The feature that does so is cache diagnostics.